A greenhouse monitoring dashboard uses Claude to explain sensor readings. Its Java test fixture reads an optional address from a settings file, passes the `Optional` straight into a request builder, and later guards against the address being missing.

Both habits change with the Claude API Java SDK version that uses API version `2026-10-21`. On the `HttpRequest` builder, the `baseUrl(Optional<String>)` overload is removed, and `baseUrl(String)` no longer accepts `null`. Resolve the setting to a real string first:

```java
HttpRequest request = HttpRequest.builder()
    .method(HttpMethod.GET)
    .baseUrl(configuredUrl.orElse("https://api.anthropic.com"))
    .build();
```

Skipping the call is no way around it, since `build()` throws an `IllegalStateException` when no base URL is set. On the reading side, `HttpRequest.baseUrl()` still has the return type `String`, and the value is now never `null`, so the fixture's null check can be deleted.